**Release checklist for a Claude Code plugin**

*First time shipping a plugin here. What should I do before release, and do I repeat everything for each version afterwards?*

Before the first release of a Claude Code plugin, work through six steps:

1. Choose a permanent name.
2. Decide how you'll version it.
3. Validate it with `claude plugin validate --strict ./your-plugin` (drop `--strict` if you omit `version`).
4. Install it from a local marketplace, a plugin catalog on your own machine, and confirm it loads.
5. Fill in the metadata users see, such as `description` and `author` in `plugin.json`.
6. Run your eval suite with `claude plugin eval`, if you have one.

Later releases are lighter. Each time, check the version, validate the plugin, and confirm that the new version loads.